**Sending each question to the right index**

An application may hold several indices, some offering different views of one document set and others covering separate documents. Each incoming question then has to reach just one of them. For multi-document search of this kind, the Claude Cookbook has a Python notebook from March 1, 2024, titled "RouterQuery engine". It exposes every index's query engine as a tool and lets Claude-backed LlamaIndex code pick among those tools per query. The LlamaIndex class that performs this routing is `RouterQueryEngine`.